Marta maintains a logistics backend and likes to talk through long bug descriptions instead of typing them into the Claude Code CLI. Keeping `Space` pressed for a full minute tires her thumb, and she dislikes the short pause before Claude Code starts listening.

She is using hold mode, the default mode of voice dictation, where recording runs only while the key is down and begins after a brief warmup. Tap mode suits her better. It toggles recording with a single keypress: she taps once to start, speaks, and taps again to send the prompt. There is no warmup, and the key doesn't need to stay held.

```
/voice tap
```

A transcript shorter than three words is inserted but not submitted. Voice dictation needs a Claude.ai account sign-in and a local microphone, and it doesn't work in SSH or cloud sessions.